**Finding which pull request a classifier got wrong**

When a custom Claude Approvals classifier misjudges a past pull request, the eval summary in Claude Code identifies it and puts the classifier's answer beside the expected one. In this abbreviated sample, five of six answers were correct, each backed by more than half of the three reviews of its case, while `pr-2092` was rated high instead of low:

```text
Right       5 of 6 answers (83%), each by more than half of its case's 3 reviews
Wrong       pr-2092 (high, expected risk = low)
```

Output of this form comes from `/eval-builder classifier`, in public beta.